Recent failed charges and recent zero-energy charges are the evidence used when an operator wants to know why a Monta charge point is failing. Working from those charges, the Monta plugin for Claude can put the question to Monta AI. The slash command that does this is `/diagnose`, one of six commands the plugin includes.